Three hostnames matter to a firewall that stands between Claude Desktop and Ubuntu's servers: `archive.ubuntu.com`, `security.ubuntu.com`, and, for Arm computers, `ports.ubuntu.com`. The firewall needs to permit HTTPS to them. The requirement dates from 2026-12-10, when v19.9903.0 (bundling Claude Code 2.1.341) moved Ubuntu package updates to HTTPS for Cowork.